**Q: Does label blocking on Claude Desktop's local Microsoft 365 connector cover text files and images too?**

It doesn't. In SharePoint and OneDrive, the connector's `sensitivityLabels` list, which names the Microsoft Purview sensitivity labels to block, applies to Word, Excel, PowerPoint, PDF, and MP4 files, identified by extension. Other file types, such as text files, images, and archives, aren't blocked by the list.

Attachments have a similar gap. A text file, image, or archive attached to an email that isn't blocked remains reachable by Claude. When the email itself carries a listed label and is blocked, its attachments are blocked along with it. Email is checked starting with Claude Desktop 5.1231.0, and files starting with version 2.37337.1.